Six places is the ceiling for comparing weather or air quality in a single widget of the Tomorrow.io Weather MCP App, which runs inside Claude conversations. A side-by-side view of current conditions in as many as 6 cities comes from Multi-Location Weather. Comparing Air Quality Index (AQI) readings for as many as 6 locations is done by Multi-Location Air Quality.